**`multiplier` above 1 in `modelPricing` and the gateway `pricing` block**

`multiplier` is a pricing value found in Claude Code's `modelPricing` managed setting and in the `pricing` block of the Claude apps gateway. With Claude Code 2.1.271, released September 14, 2026, both places began to support a `multiplier` greater than 1. The upper limit was 10. The purpose was marked-up internal chargeback rates.